Reading the reference for the first time, a bioinformatics student named Adaeze finds two similarly named objects about installed libraries. She needs to know which one she fills in to ask for software and which one tells her what is there.

In the beta Environments API of the Claude platform, the two objects have different jobs. `BetaPackagesParams` is the one used to specify the packages available in an environment, and the versions are optional. `BetaPackages` describes the packages, and their versions, that are available in that environment.

Adaeze therefore uses `BetaPackagesParams` to state what she wants, with or without version numbers. She reads `BetaPackages` when she wants a description of the packages and versions the environment makes available.